# Decision guide: a feature where users are waiting

An autocomplete box or a live support widget needs replies to appear quickly. These questions show which controls each recent Claude model offers through the Claude API.

**Does the design depend on switching thinking off?**

| Model | Way to turn thinking off |
|---|---|
| Claude Opus 5 | `thinking: {type: "disabled"}`, effort `high` or lower; 400 with `xhigh` or `max` |
| Claude Sonnet 5.5 | `{type: "between_tools"}`, effort `high` or below; `disabled` returns a 400 |
| Claude Opus 5.5 | None; effort is the only control |
| Claude Opus 5.6 | None |
| Claude Sonnet 5.6 | None; `between_tools` returns a 400 |

If the answer is yes, only the first two rows qualify.

**Does it depend on fast mode?** Opus 5 has fast mode, but only on the Claude API, so a deployment on another platform cannot use it. Opus 5.6 and Sonnet 5.6 have no fast mode unless the docs list it. The same two models also lack 300K batch output, which matters if a background job shares the model choice.

**Does it show reasoning while the user waits?** With `display: "summarized"`, Opus 5.6 and Sonnet 5.6 release the summary text only once the thinking block has ended. The interface needs some other waiting indicator until then.

**Is effort set explicitly?** An unset effort means `medium` on Opus 5.5, Opus 5.6 and Sonnet 5.6, and `high` on Sonnet 5.5, whose levels are recalibrated. A timing comparison between Sonnet 5.5 and Sonnet 5.6 with effort left unset compares `high` against `medium`.